An auction house drafts catalog entries for antique firearms with `claude-opus-5-5`. Now and then the staff watch a description begin, break off with a refusal, and continue from another model. A developer proposes a saving: stop showing text live and wait for the finished reply, so the abandoned half never arrives and never costs anything.

The saving is not real. The switch between models comes from server-side fallback, which retries a refused request on another model and is in beta on the Claude API and Claude Models on Google Cloud (Anthropic managed) under the header `server-side-fallback-2026-07-01`. When an attempt declines partway through its output, what it wrote is billed at that model's prices. A non-streaming response leaves that text out of the reply, and the charge still applies.

The developer can see those tokens on the declined attempt's entry in `usage.iterations`, and should budget for them in either mode.